p90 sits between two other percentiles used to measure latency in a Claude application. It labels the slow requests, the slowest 1 in 10. Below it, p50 labels the typical request, with half faster and half slower. Above it, p99 labels the slowest requests, the slowest 1 in 100. The `/claude-api latency-optimize` workflow assumes the median (p50) and no target unless the developer spoke of slow outliers, a deadline or a target.